Suppose a person asks whether Anthropic's Claude has a desktop option in addition to claude.ai and the iOS and Android apps. It does, under the name Claude Desktop. Counting Chat at claude.ai, Claude for iOS, Claude for Android, and the Claude Console / API, there are four other ways to access Claude, and Claude Desktop completes the set of five.